A podcast producer drafts show notes by chatting with an assistant. The opening call asked the server to hold the conversation and succeeded, but the second call, a copy of the first with the system prompt left in, came back as a 400.

The feature is message threads (beta) on Claude's Messages API, and its follow-up call, the continue request, has a smaller shape. It carries only the messages since the previous response and points to that response's `id`. Sending `system` or `tools`, even as `null`, is a 400. In the Python SDK:

```python
previous_id = reply.id  # the previous reply
new_messages = [{"role": "user", "content": "Shorten the intro."}]

reply = client.beta.messages.create(
    model="claude-opus-5-6", max_tokens=16000, cache_control={"type": "ephemeral"},
    messages=new_messages,
    thread={"type": "continue", "previous_message_id": previous_id},
    betas=["message-threads-2026-08-12"],
)
```

Always continue from the latest response; each `id` can be continued once.